**Which beta header do I need for GitHub repositories in Claude Managed Agents? I went looking for one with "github" in the name.**

The required value is the Managed Agents beta header:

```
managed-agents-2026-04-01
```

Beta headers give you access to experimental features and new model capabilities before they join the standard API. GitHub access, which means mounting a repository in a session's sandbox and using the GitHub MCP server for pull requests, is part of Claude Managed Agents and is in beta on every model. The header listed as required for it is `managed-agents-2026-04-01`, and its name doesn't mention GitHub.